Hana's mobile app repository has two instruction files. `AGENTS.md` holds project instructions written for AI coding agents in general, and `CLAUDE.md` holds the instructions she writes for Claude. She has been copying paragraphs from one file into the other so Claude sees everything, and the copies keep drifting apart.

Claude Code lets her choose which files it reads. She runs `/config` and changes the **Project instructions** setting so that Claude reads both `AGENTS.md` and `CLAUDE.md`. A colleague who wants Claude to skip the general file can set the same option to read only `CLAUDE.md`.

Two conditions apply. Reading `AGENTS.md` directly requires Claude Code v2.1.277 or later, and in some sessions Claude can't read `AGENTS.md`, so there it has to be imported from a `CLAUDE.md`.